**Q: I figured the API host and request timeout were hard-coded in Claude for Foundation Models, since it's wrapped in Apple's framework. Am I stuck with them?**

You can set both. In this beta Swift package for the OS 27 betas, the `ClaudeLanguageModel` initializer takes more than `name` (the model) and `auth` (the credential). It also accepts `baseURL`, `timeout`, and `serverTools`. When you leave `baseURL` out, it defaults to `https://api.anthropic.com`. The `serverTools` argument is where server-side tools are configured. A minimal call that relies on the default host looks like this, with `auth` holding your credential:

```swift
ClaudeLanguageModel(name: .opus5_5, auth: auth)
```